**I'm writing my first Python agent against our big MCP server. How do I connect it, approve its tools without listing each one, and use tool search?**

In the Python Claude Agent SDK, put all three in `ClaudeAgentOptions` and pass it to `query()`:

```python
import asyncio
from claude_agent_sdk import query, ClaudeAgentOptions, ResultMessage


async def main():
    options = ClaudeAgentOptions(
        mcp_servers={
            "enterprise-tools": {
                "type": "http",
                "url": "https://tools.example.com/mcp",
            }
        },
        allowed_tools=["mcp__enterprise-tools__*"],
        env={"ENABLE_TOOL_SEARCH": "auto:5"},
    )

    try:
        async for message in query(
            prompt="Find and run the appropriate database query",
            options=options,
        ):
            if isinstance(message, ResultMessage) and message.subtype == "success":
                print(message.result)
    except Exception as error:
        print(f"Session ended with an error: {error}")


asyncio.run(main())
```

Swap in your server's URL. The `*` wildcard pre-approves every tool from that server. `auto:5` starts on-demand tool loading when deferrable definitions reach 5% of the context window. The loop prints `message.result` for a successful `ResultMessage`, and try/except is needed because a single-shot `query()` raises after yielding an error result.